The buying-committee output of the Common Room plugin's account-research skill, in Anthropic's knowledge-work-plugins repository, opens with a role map table. Its five columns are:

```
Role | Contact | Title | Engagement | Source of role
```

Two further parts follow the table, Gaps and Candidates. Claude is told to produce this format when the user asks who is on, or missing from, the buying committee at an account.